The COCOMO index used by the `modernize-assess` command in Anthropic's code-modernization plugin for Claude Code is calculated from KSLOC, a system's thousands of source lines of code:

```
2.94 × KSLOC^1.10
```

The command treats the result purely as a relative size measure for ranking systems and never as a timeline or a cost, because the formula assumes human-team productivity. Claude is instructed to label the column "index" and never to print person-months, a date or a duration.